**Q: When the bio-research plugin's parameter guide asks what I can prototype fast and what my colleagues are good at, what exactly should I be thinking about?**

Each of those two questions in the Parameter Fixation Strategy reference, from Anthropic's bio-research plugin, comes with follow-up prompts that help a scientist decide which project choice to hold fixed. "What can you prototype quickly?" breaks into three: which test article you could build rapidly, which experimental conditions enable an early go/no-go decision, and what gives you the fastest feedback.

"What are people around you unusually good at?" breaks into four: the expertise of your lab, the capabilities of core facilities, the strengths of collaborators, and your own unique skill combination. That last prompt means the question covers you as well as the people nearby.